From a terminal, one curl command retrieves the webhook endpoints that belong to an organization rather than to a workspace. It sends the API key as a bearer token, the mandatory `anthropic-beta: webhooks-2026-10-07` header, and `anthropic-version: 2026-10-21`, which this endpoint lets you omit. The target is the Claude API's beta List Organization Webhook Endpoints call, `GET /v1/organizations/webhooks`, which responds with `404` until Anthropic turns the feature on for your organization.

```bash
curl https://api.anthropic.com/v1/organizations/webhooks \
    -H 'anthropic-version: 2026-10-21' \
    -H 'anthropic-beta: webhooks-2026-10-07' \
    -H "Authorization: Bearer $ANTHROPIC_API_KEY"
```